**I added our gateway key as `ANTHROPIC_API_KEY` in the `env` block of my Claude Code GitHub Actions step. I left the old `anthropic_api_key` input under `with`, figuring the env value wins. Is that fine?**

It's the other way around: the `anthropic_api_key` input overrides the `ANTHROPIC_API_KEY` variable. When you route Claude Code GitHub Actions through an LLM gateway, your organization's proxy to the model provider, remove that input from the step. Should it be the step's only input, remove the `with` key as well. For an `x-api-key` gateway, the cleaned-up step looks like this:

```yaml
steps:
  - uses: anthropics/claude-code-action@v1
    env:
      ANTHROPIC_BASE_URL: https://llm-gateway.example.com
      ANTHROPIC_API_KEY: ${{ secrets.GATEWAY_API_KEY }}
```

If the step has other inputs, `with` stays and only `anthropic_api_key` goes.